A finance controller once circulated a revenue table whose regional lines did not add up to the total. She now asks of any analysis what was checked before it reached her.

In Anthropic's Data Analyst plugin, the `/analyze` skill lists five validation checks for Claude to run before sharing results:

- **Row count sanity**: does the number of records make sense?
- **Null check**: are there unexpected nulls that could skew results?
- **Magnitude check**: are the numbers in a reasonable range?
- **Trend continuity**: do time series have unexpected gaps?
- **Aggregation logic**: do subtotals sum to totals correctly?

The aggregation logic check targets the mistake in her revenue table. If any of the five raises concerns, the skill tells Claude to investigate and note caveats. These checks make up the fourth step of the skill's workflow, between analyzing the data and presenting the findings.